"Which setting makes our pods reach Anthropic by way of the office proxy?" asks a developer whose game studio exposes its build-status server to Claude Enterprise. The tunnel runs on Kubernetes and was installed with Helm.

The MCP tunnel chart has an egress policy, a set of rules for the pods' outbound traffic, with a rule for Anthropic: `networkPolicy.egress.anthropic`. To point that rule at the HTTP forward proxy, the developer gives it the forward proxy's IP ranges and port in `values.yaml`.

On a running stack where the forward proxy was added under `networkPolicy.egress.mcpServers`, this edit starts the change that removes the direct route to Anthropic. It waits until the tunnel client's `doctor` check shows each pod using the forward proxy. The developer then removes only the proxy from `mcpServers` and applies the change.